**Q: I'm new to `/math-proof:siege`. Once the rounds of questions stop, what happens before I get my proof file?**

The siege skill in the math-proof plugin for Claude Code then enters a closing phase called the "proof tail." It begins once the round loop has ended, which can happen in three ways: a CONCLUDE verdict from the skill's ledger script, a TAIL verdict (the plan step failed three times), or the completion of round MAX_ROUNDS, the setting that caps the number of rounds. The tail has five lettered steps: (e) draft, (f) refine, (g) select, (h) commit wave and (i) finalize. A wave is a batch of worker sub-agents launched in parallel. Finalize produces the final proof.md, whose Status section says what is and is not proved.